Kwame, a freelancer finishing a client's Zoom app, has a checklist: find the keys, request the right permissions, turn on webhooks, and let the client install it. He is unsure which screen handles which task.

The Zoom plugin, a partner-built Claude plugin in Anthropic's knowledge-work-plugins repository, has a Marketplace reference that divides app configuration in the Zoom App Marketplace into four sections:

| Section | Purpose |
|---|---|
| **App Credentials** | SDK Key/Secret, Client ID/Secret |
| **Scopes** | Configure OAuth permissions |
| **Feature** | Enable Meeting SDK, Video SDK, Webhooks |
| **Activation** | Make app installable |

Each item on his list maps to one of them. The keys are under App Credentials, permissions are set in Scopes, webhooks are switched on in Feature, and the client can install the app once Kwame deals with Activation.